**MCP tunnel prerequisites: servers and access**

An MCP tunnel forwards traffic to MCP servers that run in your private network, and it does not host those servers. At least one such server therefore has to be running there already. Access is the second precondition: on Claude Platform the feature is in research preview, and you request to try it through claude.com/form/mcp-tunnels.